**Q: I've always figured that one really good example in a prompt is enough for Claude. Is there any reason to add more?**

There is. With only one example, Claude might copy that example too closely. Anthropic's prompting guide recommends three to five examples in a prompt.

When you build a prompt on Claude Platform, write three to five pairs, each made of a message that Claude might need to answer and the reply you want. An app that drafts replies to customer reviews could use four past reviews with the replies that were posted. Keep the format and tone the same across the set, and vary everything else.